**What a mod's `.catch` handler and `$.env.set` do in 2.1.301**

Priya writes mods for Claude Code, code whose hooks respond to events in a session. She is debugging two things: when a hook's `.catch` handler gets called, and how to know whether an environment variable write happened.

Claude Code 2.1.301 changed both. A mod hook's `.catch` handler now runs only when the hook throws or times out. Events raised beneath the hook's own calls skip that hook without asking its `.catch`, so Priya should not expect the handler to be consulted for them.

For variables, `$.env.set` resolves with one of two shapes:

```
{}
{ deny }
```

`{}` arrives once the variable is set or unset. `{ deny }` arrives when the write is not made, and it says why. Priya checks for `deny` to detect a write that did not happen.